The domain in a link reveals which of two Claude Sonnet 5 documents it opens. A platform.claude.com docs path running through `release-notes/system-prompts` leads to the system prompt that Claude Sonnet 5 uses in the Claude apps and on claude.ai. A link on www.anthropic.com ending in `claude-sonnet-5-system-card` leads instead to the safety evaluations and deployment decisions for the model, which make up the Claude Sonnet 5 system card.